**Filling a form field in one step with Claude's browser use tool**

Picking an entry from a select element doesn't have to involve pointer actions. Claude can name the element by reference and supply the option's visible text, or its underlying value, to be set directly. A checkbox works similarly with `true` or `false`, and other elements can receive a string or a number. In the Claude API's browser use tool (`browser_toolset_20260801`), which your application runs, this direct assignment is the `form_input` member, with inputs `target: RefTarget` and `value` (`string`, `number` or `boolean`).